**The `cma-environment` Secret**

`cma-environment` is the Kubernetes Secret, in the namespace `cma`, that holds the environment key created by the self-hosted Claude Managed Agents Helm charts. Describing the Secret shows when that key expires:

```bash
kubectl -n cma describe secret cma-environment
```

An environment key is valid for 365 days. The date that this command reports tells you when the chart-created key enters its last 60 days, the period in which a `helm upgrade` of the `cma-server` chart stores a new key.